# Decision guide: Claude Tag, Cowork or Claude Code?

Claude Tag places Claude inside Slack channels under admin-governed access: someone tags `@Claude` into a problem, hands off the work, and receives the result in the thread. Three questions settle whether it is the right product for a given need.

**1. Is the work shared or personal?**

Team work that happens in shared Slack channels belongs with Claude Tag. Personal work on your own files belongs with Cowork or Claude Code. Requests that suit Claude Tag include:

- reproducing a bug and opening a pull request
- turning a thread where a decision was made into a doc
- assembling the state of a project
- investigating a slowdown after a deploy

**2. Is the organization eligible?**

| Plan or deployment | Claude Tag available? |
|---|---|
| Team, on Anthropic's first-party service | Yes |
| Enterprise, on Anthropic's first-party service | Yes |
| Free, Pro, Max or Ultra (individual plans) | No |
| Third-party deployments | No |

A person on an individual Max plan, for example, cannot get Claude Tag through that plan, even when the work happens in Slack.

**3. Has the Slack workspace been paired?**

An eligible plan is not enough by itself. The organization has to pair its Slack workspace with its Claude organization before Claude Tag can be used. Once that is done, end users have nothing to install: they mention Claude in any channel that it is in.

When the work is shared, the plan qualifies and the workspace is paired, choose Claude Tag.